A null cursor in the response tells a Claude API client that it has reached the end of a Managed Agents thread's events. A string in that spot is an opaque cursor pointing to the next page of results. On the beta List Session Thread Events endpoint, this response field is `next_page`, and the request side offers an optional string query parameter named `page`.